**Q: Do servers in a repo's committed `.mcp.json` just work in self-hosted Claude Code sessions, or does someone have to approve them?**

Usually they work without approval. `<repo>/.mcp.json` holds project-scope MCP servers, and outside a project thread, a committed file's servers are auto-approved in cloud sessions. Two exceptions matter:

- With several repositories in one session, at most one repository's file loads.
- If the runner uses `--trust-workspace false`, sessions skip the file's servers unless settings that the repository doesn't commit approve them, for example `enabledMcpjsonServers` in the host's `~/.claude/settings.json`. This requires Claude Code v2.1.319 or later.

Self-hosted environments, which run cloud sessions on your own runners, are in public beta on Team and Enterprise plans.